**My coding assistant needs to know about libraries released in mid-2026. Surely the priciest model, Claude Fable 5.2, has the freshest knowledge?**

Price is not the guide here. Compare reliable knowledge cutoffs, meaning the date through which each model's knowledge is most extensive and reliable:

- **October 2026:** Claude Opus 5.6 and Claude Sonnet 5.6
- **June 2026:** Claude Fable 5.2 and Claude Haiku 5.5
- **January 2026:** Claude Opus 4.7 (legacy)

Claude Opus 5.6 and Claude Sonnet 5.6 reach four months further than Claude Fable 5.2. A library released in August 2026 falls inside their cutoff but after the cutoff of Claude Fable 5.2 and Claude Haiku 5.5. If you are coming from Claude Opus 4.7, any of the four current models has a later reliable knowledge cutoff.